**The privilege log review refused to start and told me my matter isn't in the log. Can I skip that step?**

You can't. The privilege-log-review skill in Anthropic's claude-for-legal litigation-legal plugin has a conflicts gate that it labels unbypassable. Before reviewing a privilege log, it looks for the matter's slug in this file:

```
~/.claude/plugins/config/claude-for-legal/litigation-legal/matters/_log.yaml
```

When the matter is missing, the skill refuses and sends you to intake:

```
/litigation-legal:matter-intake
```

Running intake first means the conflicts check happens and the matter workspace gets set up. The refusal message adds a second reason, which is that a privilege log review is work product that needs to live in the matter file.